On a `github_repository` resource, `mount_path` chooses where Claude Managed Agents (beta) clones the repository inside the session container. Leaving it out is allowed, in which case the clone lands at `/workspace/<repo-name>`. This Python entry overrides the default location:

```python
{
    "type": "github_repository",
    "url": "https://github.com/owner/repo",
    "authorization_token": os.environ["GITHUB_TOKEN"],
    "mount_path": "/workspace/project",
}
```

Here the agent finds the code at `/workspace/project` rather than `/workspace/repo`.